An agent in Claude Managed Agents can hold an agent toolset and an MCP toolset at the same time, and the Field monitor quickstart for weekly briefs is set up that way. Each toolset is a separate list item with its own `type`. One item is `agent_toolset_20260401`; the other is `mcp_toolset`, aimed at the Notion MCP server where the digest is written. The list that carries both is `tools`, in the frontmatter of `agent.md`.

```yaml
tools:
  - type: agent_toolset_20260401
  - type: mcp_toolset
    mcp_server_name: notion
```